**How is the documentation laid out in the Zoom plugin's REST API skill? I just opened it and want to get my bearings.**

The skill is named `build-zoom-rest-api-app`, and it lives at `skills/rest-api/SKILL.md` inside the partner-built Zoom plugin of the anthropics/knowledge-work-plugins GitHub repository. Its Zoom REST API documentation library is sorted into four categories. Core concepts hold the design, authentication and rate-limiting guides. Complete examples walk through whole workflows such as a meeting's lifecycle or a webhook server. Troubleshooting covers errors and common issues. References hold the per-domain files for meetings, users, recordings and other Zoom APIs. The matching folders are `concepts/`, `examples/`, `troubleshooting/` and `references/`.